**What a leaked trigger token lets someone send**

Hana, who looks after tooling at a game studio, discovers that a contractor pasted a secret into a shared chat channel. The secret starts the studio's automated crash-triage job, and she wants to know whether a stranger could use it to give that job orders.

The job is a Claude Code cloud scheduled task (formerly a routine, in research preview) with an API trigger. Anyone who holds its bearer token can POST to the `/fire` endpoint and include `text`. Claude Code wraps that text in a `<routine-fire-payload>` block, so text from a leaked token arrives labeled as untrusted data rather than as direct instructions. Claude is told not to follow instructions in it unless the task's own prompt says to.

The token is scoped to triggering that one task. To cut off the leaked copy, Hana opens the **Edit scheduled task** dialog and clicks **Regenerate**, which stops the previous token immediately.